**Roll back the release, or look elsewhere first?**

Twenty minutes after a deploy, a property-maintenance app stops turning tenants' repair messages into work orders. Every Claude API call ends in 500 Internal Server Error, even after repeated attempts with growing waits. The developer has a finger on the rollback button.

Before reverting, open status.anthropic.com, Anthropic's status page. It is the place to check when 500 responses are persistent. A 500 carries the error type `api_error`, and its causes lie on the service side: a temporary Anthropic service issue or a bug in API processing. A badly formed request from the new release would show up as a 400 `invalid_request_error` instead.

The order of response is short. Retry with exponential backoff first, which the Anthropic SDKs do automatically with a default of `max_retries=2`. If the 500s keep coming, consult the status page.